**The MCP server's two roles in external authorization**

External authorization is the optional authorization between a Model Context Protocol (MCP) server and a third-party resource server, started by URL mode elicitation, a request that sends the user to an external URL. In specification version 2026-07-28, it gives the MCP server two OAuth roles at once. Toward the MCP client, the server is an OAuth resource server. Toward the third-party resource server, it is an OAuth client. For example, an MCP client calls a tool that requires a third-party service, and the MCP server needs credentials for that service.